**Value matching in Claude Code `Tool(param:value)` rules**

In a `Tool(param:value)` deny or ask rule, Claude Code supports `*` in the value on most tools as a wildcard for any sequence of characters. `Agent(isolation:*)` therefore matches any explicit isolation value. A rule without `*` must match the parameter's whole value. Whitespace around the colon is ignored. A parameter that the model omits is never matched, so `Agent(model:*)` doesn't match a call that leaves `model` unset.